A beekeeping-supplies company is growing its hive-yield forecaster, where Claude runs small statistical scripts without going online, and finance wants to know when those runs start costing money.

Claude Platform's code execution tool, which runs Bash commands and file operations in a sandboxed container, is billed by execution time for requests that include neither `web_search_20260209` nor `web_fetch_20260209` (or later versions). Against that time, each organization gets 1,550 free hours every month. Usage beyond the allowance is charged at $0.05 USD per hour, per container.

As a worked example, a month with 1,800 hours of execution time is 250 hours over, which comes to $12.50 on top of token costs. The allowance belongs to the organization, and execution time has a 5-minute minimum. Requests that do include one of those web tools incur no code execution charge beyond input and output tokens.